A historical society is digitizing old newspapers and plans to send high-resolution page scans to Claude through Amazon Bedrock. Its developer hoped to pass links to the scans, several pages per request. Claude vision is stable on both Amazon Bedrock and Amazon Bedrock (bedrock-runtime), but the same three restrictions shape the design on each.

First, image sources must be base64, meaning the encoded scan is embedded in the request as `{"type": "base64", "media_type": ..., "data": ...}`. Links and Files API references are not available. Second, a single image may be at most 5 MB, and that figure applies to the base64-encoded form, so the developer should measure each scan after encoding it. Third, the total request size is lower on these platforms, which matters when several pages share one request.